Months ago a university's systems administrator pointed Claude at one host as an entry point to campus services. That host now runs the token server, and entering it in that role fails.

In Claude Tag's **Connect an authorization server** dialog, he sees "That address is already connected as a gateway. Enter your authorization server's own addresses, or remove the gateway first." The token endpoint or the **Issuer URL** value matches a gateway connected in one of the organization's bundles. One address can't be both, because a token sent to the gateway could be replayed to the server as a grant.

If the match were a mistake, he would enter the token endpoint and issuer identifier his server publishes. To give the address to the server, he removes the gateway first:

1. Delete the gateway's connection from its bundle.
2. In the **Gateways** table under **Federated agent access**, click **Remove** in the gateway's row.